After a reorganization at a travel startup, a backend developer finds an account in the company's Claude organization that is still attached to a team area it no longer serves. Her goal is to cut that one link. In the Claude API, the account is a service account, the area is a workspace, and the beta endpoint named Remove Workspace From Service Account does the job. It uses the **DELETE** method and takes two IDs in its path, one for the service account and one for the workspace.

```
DELETE /v1/organizations/service_accounts/{service_account_id}/workspaces/{workspace_id}
```

She substitutes both `{service_account_id}` and `{workspace_id}` before sending the request. Authentication must be an OAuth access token with the `org:admin` scope, which she can obtain through `ant auth login --scope org:admin` or a workload identity federation rule. An Admin API key would not be accepted.